**Media Examples and Meeting-Feature Examples for the Zoom Windows Meeting SDK**

The working code in the `zoom-meeting-sdk-windows` skill, from the partner-built Zoom plugin in anthropics/knowledge-work-plugins, can be compared in two groups. One group handles video, audio and shared screens. The other handles in-meeting features such as chat. All of these files are in the skill's `examples/` folder.

**Media examples**

| File | What it covers |
|---|---|
| `raw-video-capture.md` | Capturing video in YUV420, a planar raw video format; recording versus streaming; permissions |
| `share-raw-data-capture.md` | Capturing screen share raw data as YUV420 frames from shared content |
| `send-raw-data.md` | Sending custom video, audio or share through a virtual camera, mic or share |
| `local-recording.md` | Local MP4 recording, with the permission flow and encoder monitoring |
| `custom-ui-video-rendering.md` | Custom UI with a video container, in an active speaker plus gallery layout |

**Meeting-feature examples**

| File | What it covers |
|---|---|
| `breakout-rooms.md` | 5 roles; creating, managing and joining breakout rooms |
| `chat.md` | Sending and receiving messages; rich text, threading and file transfer |
| `captions-transcription.md` | Live transcription and closed captions; multi-language translation |

The two groups differ in subject, but the skill claims that a single method underlies the whole SDK. In its view, each of the Zoom Windows Meeting SDK's 35+ features can be implemented by getting the controller, implementing the event listener, and then registering and using it. The skill refers to this as the 3-step pattern.